The MyChatBot connector for Claude teaches a business's AI sales agent in two ways. When the user tells Claude the shipping rules and returns policy, Claude writes the FAQ that the agent quotes from. When pointed at a product feed, the connector imports the whole catalog, which its listing describes as indexed, searchable and filterable by the attributes that customers actually ask about.